**Create connect token: fields and cautions**

**Create connect token** appears under **Connect tokens** on an MCP tunnel's page in claude.ai. A Claude Enterprise Owner clicks it, enters a name, and selects a lifetime under **Expires in**. The token is displayed a single time, so it has to be copied then, and its expiry date should be written down for tracking. One warning applies: every tunnel client that connects using the token can receive any request for the tunnel.